Sessions for a clinic-scheduling assistant started fine yesterday. Today every attempt to start one returns a 400 error, and the only change is a calendar MCP server at `mcp.example.com` that was added to the agent.

The cause is the cloud environment's `limited` networking in Claude Managed Agents (beta). The `allow_mcp_servers` field defaults to `false`, and in that state a session cannot be created when the agent declares an MCP server whose host is missing from `allowed_hosts`, the list of reachable hosts. Servers declared by any agent it can delegate to are checked the same way.

Either of two changes fixes it: setting `allow_mcp_servers` to `true`, or listing the host, as this Python SDK call does:

```python
environment = client.beta.environments.create(
    name="scheduler",
    config={
        "type": "cloud",
        "networking": {
            "type": "limited",
            "allowed_hosts": ["mcp.example.com"],
        },
    },
)
```